Matt Brown, Zapier's Senior Manager of Influencer Marketing, used Claude Cowork to build a live influencer marketing dashboard hosted on GitHub Pages. Updated daily, it visualizes reach, views, clicks, and conversions against quarterly goals. Brown said Claude handled the end-to-end development: chart design, JavaScript and HTML code generation, layout decisions, and debugging. His own role was to review outputs, request changes, and confirm each iteration before deployment, in what he called a tight Cowork loop.